**I'm new to connecting tools to Claude. Can a connected server ask me something in the middle of its work, or does it have to finish first?**

It can ask in the middle, through a feature called elicitation. With elicitation in Claude and Claude Code, a Model Context Protocol (MCP) server is able to stop partway through a call and request input from you in one of two ways: it shows you a form, or it sends you a link. The server then picks up where it left off, so the same call continues. This works with MCP servers that support elicitation.